**Putting `org/repo` at `/workspace/repo` from Java**

Say `https://github.com/org/repo` should appear at `/workspace/repo` in a Claude Managed Agents session, authorized with a GitHub token. The Anthropic Java SDK expresses this as one object, called a repository resource, with a builder method for each value:

```java
BetaManagedAgentsGitHubRepositoryResourceParams.builder()
    .url("https://github.com/org/repo")
    .mountPath("/workspace/repo")
    .authorizationToken("ghp_your_github_token")
    .build()
```

To compile it, import the beta class by its full name, `com.anthropic.models.beta.sessions.BetaManagedAgentsGitHubRepositoryResourceParams`. The string `ghp_your_github_token` is a placeholder for a real token.